**We route to a cheaper backup model in two places: the `fallbacks` parameter and our own retry code. What must we check before turning on async tools in the Claude Messages API?**

Check that every one of those backup models supports async tools. The rule applies to any request that contains the wait tool, a running result (a result saying a call is still in progress), or a late result (one delivered afterward for an earlier call). With server-side fallback, a single unsupported model listed in `fallbacks` makes such a request return a 400 error. Your retry code gets no exemption: a model that your application falls back to on the client side must support async tools as well. Audit both lists, since declaring the wait tool is enough to trigger the requirement.